# Decision Guide: Model, Tools and Color for a Claude Code Plugin Agent

These four decisions follow the agent-development skill in Anthropic's plugin-dev toolkit (repository anthropics/claude-plugins-official). The `model`, `tools` and `color` settings are fields in the YAML frontmatter at the top of the agent's Markdown file.

**Is an agent the right component?** Choose an agent, an autonomous subprocess, when a complex, multi-step task should be handled independently. Choose a command when the action is one that the user initiates.

**Which model should it use?** Set the required `model` field to `inherit`, which uses the same model as the parent, unless the agent needs specific model capabilities. In that case the skill offers `sonnet` (Claude Sonnet, which it labels balanced), `opus` (Claude Opus, labeled most capable and expensive) and `haiku` (Claude Haiku, labeled fast and cheap).

**Which tools does it need?** The optional `tools` array restricts the agent to the tools it names, and leaving it out grants access to all tools. The skill recommends the minimum needed, following the principle of least privilege. Its common sets match the type of work:

- Read-only analysis uses `["Read", "Grep", "Glob"]`.
- Code generation uses `["Read", "Write", "Grep"]`.
- Testing uses `["Read", "Bash", "Grep"]`.
- Full access comes from omitting the field or using `["*"]`.

**Which color fits the work?** The required `color` field identifies the agent visually in the UI. Pick `blue` or `cyan` for analysis and review, `green` for success-oriented tasks, `yellow` for caution and validation, `red` for critical and security work, and `magenta` for creative and generation tasks.